**Month-end survey grading for linked customers**

Each month, an employee survey product scores thousands of free-text answers in one bulk job. Its customers already pay for their live chat usage through their own Claude organizations, and the developer wants the bulk job charged the same way.

That arrangement is Linked billing, a beta feature of Claude Platform OAuth, and it doesn't extend to Message Batches. A request inside a message batch can't bill a customer. The survey company has to send those requests as ones that it pays for, in either of two ways: set `bill_to` to `self`, or leave out the `billing_policy` field. Anthropic then bills the company's own organization as usual.

One exception applies. An organization that Anthropic has limited to billing customers can't pay for model requests itself, so it can't use Message Batches at all.